Any tool left out of a new tool array is gone from a Claude Managed Agents session after the update, since the array overwrites the earlier list in full. Passing `[]` leaves no tools, and skipping the field keeps the current ones. Three entry types are accepted: `BetaManagedAgentsCustomToolParams`, `BetaManagedAgentsMCPToolsetParams` and `BetaManagedAgentsAgentToolset20260401Params`. This is how `tools`, nested under `agent`, behaves in the beta Update Session endpoint (`POST /v1/sessions/{session_id}`), which accepts it only for non-running sessions created from an agent or deployment reference.